**Q: I cloned the ClaudeForFoundationModels repo and spotted an `Examples` folder. What's in it, and will it run on my machine?**

Look at `Examples/ClaudeExample`. It's a complete working program for Claude for Foundation Models, the beta Swift package that makes Claude available through Apple's Foundation Models framework. The example is a command-line target that streams one chat turn to your terminal. Adding the `--search` flag turns on server-side web search for that turn. Whether it runs depends on your operating system: the host must be on macOS 27, which is in beta. The package also requires Xcode 27 (beta), and usage is billed to your Anthropic account at standard API pricing.